Developers who want to give the Model Context Protocol (MCP) new capabilities, for instance interactive UIs or long-running work, have a formal route that leaves the core protocol untouched. MCP Apps and Tasks are both delivered through this route. It is the versioned extensions framework introduced with the MCP 2026-07-28 spec release, which went live on July 28, 2026.